# How to Finish Enterprise Frontier Safeguards Setup on Claude Platform

Use these steps once Anthropic has approved your company for Enterprise Frontier Safeguards (EFS), which is in beta. They apply to Claude Platform and take place mostly in the Verification Portal, the site where companies apply to Anthropic programs.

**Settle three questions first**

- Will you accept the terms? EFS and Enterprise Data Controls need them. The data retention exemption, which lets an organization with Legacy zero data retention use supported Covered Models (the models that require data retention), does not.
- Is each organization for internal use or customer use? Base the answer on how the organization is really used.
- Which organizations will you link, and will you create a new one?

**Run the setup**

1. Go to portal.anthropic.com.
2. Under **Programs**, open **Enterprise Frontier Safeguards**.
3. Click the setup button that the page shows. **Finish setup** is one example of its label.
4. Answer the prompts. They ask how each organization is used and whether it processes PHI (protected health information).
5. Check that every organization you need is offered for linking. If one is missing and the prompts give no reason, contact Anthropic support.
6. Stop when you reach the terms and act on your earlier decision. For EFS or Enterprise Data Controls, confirm the program requirements and accept. For the exemption alone, finish without accepting.

**Confirm access after accepting**

Open the Programs page in the Claude Console at platform.claude.com/settings/programs. **Configure** on that page means that you have access.